`page` is the query parameter that curl users add to move through results from Claude Platform's Usage and Cost Analytics API (beta). Its value is the `next_page` cursor from the previous response. All other parameters stay exactly as they were, and the loop continues while `has_more` is true. HTTP 410 reports that the cursor expired at a data refresh; restart from the first page.

```bash
curl --globoff \
  "https://api.anthropic.com/v1/organizations/analytics/usage?starting_at=$START&group_by[]=api_key_id&page=$NEXT_PAGE" \
  -H "x-api-key: $ANTHROPIC_API_KEY" \
  -H "anthropic-beta: analytics-usage-cost-2026-08-24"
```